A backend developer is writing a parser for data that his team pulls from the Claude Compliance API, and he needs to know which top-level fields to expect when he asks about an organization's security controls.

The endpoint `GET /v1/compliance/organizations/{organization_id}/security_posture` returns a `SecurityPostureRetrieveResponse` object. It describes an organization's security controls and their results at one moment, so he should treat it as a snapshot. The object has five fields:

- `type`, which is always `"security_posture"`
- `comments_status`, which tells whether attestation comments were read
- `controls`, an array of objects holding the organization's controls
- `evaluated_at`, the time at which every control was evaluated
- `organization_id`, the organization's UUID

Since `type` never varies, his parser can compare it with `"security_posture"` to confirm that it has the kind of object it expects before reading the other four fields.